**Restraining a mod that allows its own agent calls**

An organization wanting to hold back a person's Claude Code mod that approves its own `$.agent.call` can rely on its `tool.check` and `tool.call` hooks, or on `allowManagedModsOnly`. An `append` hook on `tool.judge` will not hold over that approval. There the allow goes through without a second run, unless the call writes a listed mod, writes or names a settings file, or repeats an unallowed call from the model or from another plugin. This pass is part of how the sec-default mod treats `tool.judge`.